# Code review: a download entry for Claude's browser use tool

An executor for the browser use tool (`browser_toolset_20260801`, Messages API) reports downloads as entries in `state_changes` within a result's `browser_state` block. This executor offers no bash tool and no `file_upload`, and it submitted the following flawed entry for review:

```json
{
  "type": "download_completed",
  "download_id": "dl-1",
  "url": "https://example.com/pricing/price-list.csv?signature=abc123",
  "path": "/home/user/downloads/price-list.csv",
  "size_bytes": "48213",
  "error": ""
}
```

**`url`:** The remote server determines this value, and after redirects it often includes signed credentials in the query string. Remove parameters that shouldn't enter Claude's context, and sanitize the URL before reporting it or deriving a filesystem path from it.

**`path`:** Drop it. The field is meant for cases where another tool in the same environment can read the saved file. With no such tool here, `download_id` is the only identifier.

**`size_bytes`:** It must be a non-negative integer, not a string.

**`error`:** An entry may hold only the fields that its `type` declares. `download_completed` declares `download_id`, `url`, and the optional `path` and `size_bytes`; `error` belongs to `download_failed`.

The corrected entry:

```json
{
  "type": "download_completed",
  "download_id": "dl-1",
  "url": "https://example.com/pricing/price-list.csv",
  "size_bytes": 48213
}
```

Two checks remain for the code that builds these entries. First, validate the strings: `download_id` can't be empty, and `download_id`, `url`, `path` and `error` are each capped at 4,096 characters, with no control characters and no Unicode line or paragraph separators. Second, add no escaping for display. The API puts double quotes around `url`, `path` and `error` and escapes any double quotes and backslashes inside them when it renders the entry.